The Informatica plugin for Claude has two prerequisites. It needs an Informatica IDMC tenant, where IDMC stands for Intelligent Data Management Cloud, and it needs the Informatica Catalog Discovery connector. The plugin's Claude marketplace listing states both together: "Requires an Informatica IDMC tenant and the Informatica Catalog Discovery connector." The plugin itself provides governed catalog discovery, which covers finding assets in the enterprise catalog and checking their governance metadata.